A game studio's build engineer, Rasmus, listed a packaging command in his project's Claude Code settings so that it would be left out of the sandbox. On his company laptop the entry has stopped having any effect, and he asks the administrator why.

The cause is a change in Claude Code 2.1.282 to `sandbox.excludedCommands`, the setting Rasmus used. It now ignores entries from project and local settings in either of two cases. The first is when managed settings or `--settings` set `allowUnsandboxedCommands: false`. The second is when managed settings set `allowManagedDomainsOnly: true`; for this one, only managed settings count.

The studio's managed settings contain `allowUnsandboxedCommands: false`, so Rasmus's project entry is ignored. Moving it to his local settings would not help, since local entries are ignored under the same conditions.